**My understanding is that only tools set to `always_ask` ever need sign-off in Managed Agents, and `auto` never comes back to me. Correct?**

Not quite. Two situations make a Managed Agents tool call pause for your decision. One is the `always_ask` permission policy. The other is the `auto` policy when it reaches no determination for that call. A client that uses `auto` therefore still needs code for answering paused calls.

In either case the session waits until your client sends a tool confirmation event that allows or denies the call. In the Anthropic Java SDK, that event is built with `BetaManagedAgentsUserToolConfirmationEventParams` and sent through `client.beta().sessions().events().send(...)`. A paused call shows up on the event stream with an evaluated permission of `BetaManagedAgentsAgentEvaluatedPermission.ASK`.